Showing how large a file is, or estimating how much of the context window a resource would take, requires a byte count. A Host in the Model Context Protocol (MCP), schema version 2026-07-28, can read one from a resource link when it is known and supplied. The figure counts raw content bytes, not the base64-encoded length and not tokens. It lives in the optional `size` field of `ResourceLink`.

```ts
size?: number;
```